The Deploy to Vercel skill takes a user from having work in Claude to having it online. The user says "I want this on the web" and instantly gets back a shareable link, which can be claimed into the user's own Vercel account later. Andrew Qu, Vercel's Chief of Software, contrasted this with the earlier experience, in which people spent a lot of time downloading a zip, signing up for a new account and figuring out how to deploy.